**Attach the key now, sort out features later?**

*Deadline's close. If something we depend on stops working, I'll roll back to how the workspace was.*

There's no rollback for this step. Attaching a customer-managed key, an encryption key that your organization controls, to a Claude Platform workspace is permanent, and it turns off some features. That applies when you do it as part of setting up Enterprise Frontier Safeguards (EFS, in beta). Reverse your order: look up which features get turned off, compare them with what the workspace's applications use, read Anthropic's guidance on what to know before attaching a key, and attach it only after that.